For an agent to get an access token through a workload authorization grant, a self-hosted Claude Managed Agents server has to know which OAuth authorization servers to ask. It also needs the agent identity settings in place and entries in `mcp.allowed_hostnames`. The authorization servers are named in a list that exists only in the settings file, `agent_identity.wag.authorization_servers`. If that list is missing, new vault credentials of type `wag` are turned away, and a call made under a stored `wag` credential doesn't succeed.